Classifying where a recommendation was placed, as documented, is different from asserting a universal AI ranking. The Claude marketplace plugin AI Visibility - Automations.app has a skill that does the first and avoids the second. Its listing words the job as "Classify documented recommendation placement without claiming a universal AI ranking," and the skill is named ai-visibility-answer-position.